**Q: What should we ask employees to find out whether Claude Cowork is worth it?**

Anchor the measurement of Claude Cowork's value on three questions:

1. What new work is getting done that wasn't feasible before?
2. What business outcome is tied to that new work?
3. Where time is being reclaimed, what is it going toward?

Anthropic recommends collecting answers through recurring user surveys that are anchored to specific workflows. In practice, that means asking a team about a particular task it now delegates to Claude Cowork, such as producing a research memo or a formatted report. These questions look past time saved, which is the easiest measure but misses the biggest source of impact in a rollout: work that wasn't being done at all before.